**I'm new to Claude Code. How do I tell it about our repo's conventions, and that some folders are off limits?**

Run `/init` in Claude Code. That command generates a `CLAUDE.md` file, which is where you teach Claude about your repository. After it is generated, add three kinds of information yourself: your conventions, your test commands, and any directories that should not be modified.

The additions might look like this, with your own project's details in place of these examples:

```markdown
Conventions: use named exports.
Test command: npm test
Do not modify: vendor/, generated/
```

Treat `/init` as the first step only. The generated file is a starting point, and the conventions, test commands and protected directories are what you add to it.